**Q: A local session ID that I saved a while ago now gives me a 404 from the Claude Compliance API. It worked before. What happened?**

Retention is one cause to check. The Compliance API enforces retention at the moment it serves a response from `GET /v1/compliance/apps/sessions/local/{local_session_id}`. Once every inference call in a local session has aged out, retrieving that session returns 404, even though the same ID returned a session earlier.

A session that has only partly aged out behaves differently. It is still returned, but calls older than the child organization's retention boundary are no longer reflected, and `created_at` shows the earliest call that is still retained.